Reports of skill usage per RBAC group should be keyed on the group's identifier rather than its display name. In Get Skill Usage (`GET /v1/organizations/analytics/skills`), the Claude API endpoint for Claude Enterprise organizations with a `read:analytics` key, the display name in `rbac_group_name` depends on name resolution being available and turns null for a deleted or unresolvable group. The tagged value (`rbac_group_...`) matches the spend-limits API spelling and stays stable. It arrives in `rbac_group_id` when the request includes `group_by[]=rbac_group_id`.